# How to find an agent's advisor model in `anthropic_beta_agents`

The `anthropic_beta_agents` data source in the Anthropic Terraform provider lists Claude Managed Agents, and its schema has two places that hold an advisor model id. The provider is public beta software, and breaking changes may occur as development continues.

**1. Read the agents.** Every argument of the data source is optional. When `max_items` is unset or 0, all items are fetched.

```hcl
data "anthropic_beta_agents" "all" {
  include_archived = false
}
```

**2. Look at `multiagent` on each item.** This attribute holds the multiagent orchestration configuration and is null for a single-threaded agent.

**3. Check the coordinator path.** The nested schema for `items.multiagent.coordinator.agents` has the read-only attributes `advisor` and `agent`. The advisor model id is the `model` (String) under `advisor`. The neighboring `agent` attribute holds an `id` (String) and a `version` (Number).

**4. Check the `multiagent_20261001` path.** Here `advisor` says whether the session's primary thread can consult an advisor model. Like its siblings `subagents` and `workflows`, it has two read-only nested attributes, `disabled` and `enabled`. None of the three `disabled` schemas lists any attribute, so no model id is found there. The id is the read-only `model` (String) inside the `enabled` block.

The two locations, written as schema paths, are:

```
items.multiagent.coordinator.agents.advisor.model
items.multiagent.multiagent_20261001.advisor.enabled.model
```

Both `model` attributes are strings described as "The advisor model id." They are separate from `items.model.id`, which names the model that powers the agent.